**One typo before a fleet-wide push**

Ravi is about to send a settings change to 2,000 Windows machines on Friday afternoon. The change tells Claude Code to trust a sign-in server on the company's public address block, and he typed the range as a bare string with no brackets.

That mistake would block sign-ins. The `gatewayInternalNetworks` managed setting (Claude Code v2.1.268 or later), which permits a Claude apps gateway on organization-owned public IPv4 space, must be a list of strings. If the value has another type, or any entry breaks a validation rule, such as two overlapping blocks or a prefix outside `/8` to `/32`, Claude Code refuses new gateway sign-ins on that machine.

Ravi corrects the value to a list, installs it on one machine, and runs `/login` there before deploying. A wrongly typed value also shows up among the invalid managed settings that Claude Code reports.